Before shipping a literature-review agent, Amir, a biotech developer, wants to see what happens when old tool output is dropped and the conversation is summarized in the same run. He is also tempted to reuse whatever numbers he finds.

The Claude Cookbook's context-engineering demo of March 20, 2026 ran tool-result clearing, compaction and the memory tool together on the Claude API, in Python, with betas `context-management-2025-06-27` and `compact-2026-01-12`. Its clearing trigger was 200,000 input tokens and its compaction trigger 180,000, both above the first batch's ~167K tokens. The second batch pushed context to ~330K. Clearing fired first, and keep=6 dropped the earliest reads, leaving ~210K. Compaction then fired on what clearing left, while memory was active throughout.

Amir should not copy those values. They were tuned for demonstration, so that all three features activated in one run, and a production config depends on his agent's context-growth pattern.